**`--workdir /workspace` on Linux**

`--workdir` tells `ant beta:worker poll` which directory to work in, and omitting it leaves the worker in the current directory. For a Claude Managed Agents self-hosted environment (beta) on Linux, use `/workspace`, the location where Anthropic's cloud sandboxes keep skills and repositories. Create it before starting:

```bash
sudo mkdir -p /workspace && sudo chown "$USER" /workspace
ant beta:worker poll --workdir /workspace
```

The always-on worker reads `ANTHROPIC_ENVIRONMENT_KEY` and `ANTHROPIC_ENVIRONMENT_ID`, the queue credential and the environment ID on the Claude API, and polls until you stop it.